**Q: Which tools come with Clay for Claude? Exact names, please.**

Clay's listing in the Claude marketplace names seven tools:

- `find-and-enrich-contacts-at-company`
- `find-and-enrich-list-of-contacts`
- `find-and-enrich-company`
- `add-contact-data-points`
- `add-company-data-points`
- `get-credits-available`
- `get-existing-search`

Their prefixes sort them into three groups. Three names begin with `find-and-enrich`, and they refer to contacts at a company, a list of contacts and a company. Two begin with `add` and end in `data-points`, one for contacts and one for companies. The remaining two begin with `get` and refer to available credits and an existing search. Clay is a prospecting tool for company and contact research inside Claude.